A Claude artifact can be moved between folders by its owner or by another person, and Anthropic's Compliance API activity feed (`GET /v1/compliance/activities`) tells the two cases apart. On the `claude_artifact_moved` activity, one optional boolean is `true` for a move made by the artifact's owner and `false` for a move made by anybody else. That field is called `moved_by_owner`.